Before building a mapping layer, the developer of a wedding-venue booking assistant wants to know which columns from her venues table Anthropic requires when she registers each venue as a customer of her Claude API product.

None of them is required. In a Claude Platform user profile, the record that identifies one end customer's traffic, every field is optional. The single exception is an end customer who buys API access from you, which needs `access_type` set to `passthrough`. Her venues just use her product, so that doesn't apply.

Alongside `access_type`, `POST /v1/user_profiles` accepts:

- `name`
- `metadata`
- `external_user_details`, containing `entity_type`, `country`, `reference_id`, `onboarded_at`, `account_status`, `name_hash` and `email_hash`

She can map whichever of these she has. The Create a user profile API reference gives each field's type, format and length limit.